Matching coding-assistant activity to the staff directory is the next task for a developer at a wedding photography booking platform. She expects opaque user IDs and has started designing a lookup table to translate them into names.

For most people, the table is unnecessary. The Claude Code Analytics API identifies who did the work in each record's `actor` field. Developers who authenticate through OAuth, the most common case, appear as a `user_actor` carrying an `email_address`:

```json
"actor": {
  "type": "user_actor",
  "email_address": "developer@example.com"
}
```

She can join that address directly to the directory. Two cautions apply. Usage authenticated with an API key arrives as an `api_actor` with `api_key_name` instead, so her code should check `type` before reading the email. One actor can also have several records for the same day, one per combination of dimension values such as `terminal_type`, so she should add them up for daily totals.